**Preparing a Mac for agent desktop control**

A Mac running macOS 12 or later, with Python at version 3.11 or above and the UV package manager installed, meets the software side of the checklist. One permission remains: whichever terminal or application launches the server must be granted Accessibility permissions. Together these four items are the minimum that the Claude marketplace listing sets for MacOS-MCP, an MCP server that bridges AI agents with macOS.